**Claude CLI binary in Claude Desktop on 3P**

The Claude CLI binary is the helper program that runs conversations in Claude Desktop on third-party (3P), the mode that uses an organization's own inference provider. Every import of claude.ai history also runs through it. The binary arrives separately from the app: Claude Desktop downloads the version it needs when you start a new conversation or task. The exception is an organization that deploys the offline installer.